**Q: How do I send extra beta flags for one Bedrock memory store in the Anthropic Terraform provider, and what if the API later rejects one of them?**

Use the optional `betas` argument of `anthropic_beta_bedrock_memory_store`. It is a list of strings sent in the `anthropic-beta` header. These values are added to `managed-agents-2026-04-01`, which is always sent, and to the provider's own `betas`. Changing only this list updates the resource in place.

Should the API stop accepting one of the values, correct the list in your configuration and then run:

```shell
terraform apply -refresh=false
```